Before asking a user for input, a Model Context Protocol (MCP) server on version 2026-07-28 has to check which modes the client accepts, because using an undeclared mode is not allowed. A value of `{ "form": {}, "url": {} }` tells the server that both form mode and URL mode are supported. A value of `{}` does not mean that nothing is supported: it stands for form mode alone, so URL mode is off limits. The client sends this value with every request, as its `elicitation` capability.